**Worked example: tracing three payloads through `getCallHistory`**

In Anthropic's knowledge-work-plugins repository, the partner-built Zoom plugin offers a phone example called "Phone API Service Pattern (Migration-Safe)". Its `getCallHistory` function normalizes v2/v3-style Zoom Phone payloads, meaning that it gives downstream code one consistent shape whichever field names the response uses. With `data` as the parsed JSON response, the normalizing step is:

```javascript
return (data.call_history || data.call_logs || []).map((row) => ({
  callHistoryUuid: row.call_history_uuid || row.id,
  callId: row.call_id,
  raw: row,
}));
```

**Case 1: the preferred fields.** Suppose the response has a `call_history` array whose rows include `call_history_uuid` and `call_id`. The first option in each expression is taken. The output object gets `callHistoryUuid` from `row.call_history_uuid` and `callId` from `row.call_id`, and it keeps the untouched row under `raw`.

**Case 2: the fallback fields.** Now suppose `call_history` is absent and the response has `call_logs`, with rows that carry `id` and no `call_history_uuid`. The function reads its rows from `call_logs`, and `callHistoryUuid` is filled from `row.id`. Downstream code still sees the same three properties as in the first case.

**Case 3: neither list.** If the response has no `call_history` and no `call_logs`, the expression resolves to `[]`, and the function returns an empty array.

The second case is one that the example's operational notes want made visible. They advise adding explicit logging whenever a fallback field, `call_logs` or `call_path`, is encountered. They also say to remove the fallback path once the migration is complete.